Moving a session to the Desktop app, converting it into a background session, and starting a background copy with `/fork` are three things a Claude Code user gives up under one experimental feature. That feature is Code Mode, in which Claude makes tool calls by writing JavaScript that Claude Code runs. Someone who expects to need any of the three should consider that before enabling Code Mode, which is off by default.